**One agreement for both the Claude API and HIPAA-ready Enterprise**

Whether a single contract can span Claude API usage and the HIPAA-ready Enterprise plan depends on its signing date. Agreements signed after December 2, 2025 can include both. An API agreement from before that date reaches no further than the API, and an organization holding one must sign a new agreement with its Anthropic account team to add Enterprise plan access. The contract in question is the Business Associate Agreement (BAA).